# Design note: authentication for an agent built on the Claude Agent SDK

**Question.** How should our product's agent authenticate?

**Option ruled out.** We cannot offer claude.ai login or claude.ai rate limits to our users. Anthropic does not permit third-party developers to do so unless previously approved, and the rule covers agents built on the Claude Agent SDK. We have no such approval, so the choice is between an Anthropic API key and a supported third-party API provider.

**Option A: Anthropic API key.** The key comes from the Claude Console and is set in the shell where the agent runs. The macOS and Linux form is `export ANTHROPIC_API_KEY=your-api-key`. The Windows PowerShell form is `$env:ANTHROPIC_API_KEY = "your-api-key"`.

**Option B: a third-party provider.** Each provider is selected with environment variables and paired with that cloud's credentials.

| Provider | Environment variables | Credentials |
|---|---|---|
| Amazon Bedrock | `CLAUDE_CODE_USE_BEDROCK=1` | AWS |
| Claude Platform on AWS | `CLAUDE_CODE_USE_ANTHROPIC_AWS=1` and `ANTHROPIC_AWS_WORKSPACE_ID` | AWS |
| Google Cloud's Agent Platform | `CLAUDE_CODE_USE_VERTEX=1` | Google Cloud |
| Microsoft Foundry | `CLAUDE_CODE_USE_FOUNDRY=1` | Azure |

**Details to watch.** Two providers use AWS credentials, and their variables are different. Claude Platform on AWS needs a workspace ID in `ANTHROPIC_AWS_WORKSPACE_ID` as well as its switch. The variable for Google Cloud's Agent Platform contains the word `VERTEX`, which does not match the provider's name.

**Decision.** Start with Option A for development, and use Option B for any deployment that authenticates through one of the four providers.